**The three parts of a share**

A share describes one kept change in a measured latency search, the process that compares many speed changes to a Claude API workload on an eval. It has three parts: seconds, quality and cost per task. Each part is the amount the result moves when that change alone is turned off and everything else stays on. Because changes interact with one another, the shares of all kept changes are not expected to total the result's whole gain.